An investment banking vice president is about to send a model to a client and needs to know that switching between cases breaks nothing. The 3-statement-model skill in Anthropic's anthropics/financial-services repository gives Claude four scenario audit checks for a model with Base, Upside and Downside cases.

First, the scenario toggle, a dropdown in the Assumptions tab, has to switch all statements. Second, the balance sheet has to balance in all scenarios, meaning assets equal liabilities plus equity. Third, cash has to tie out, with ending cash on the cash flow statement matching cash on the balance sheet. Fourth, the hierarchy Upside > Base > Downside has to hold for net income, EBITDA, FCF (free cash flow) and margins. A Downside EBITDA above the Base figure would fail that last check.